**Q: Our legal department finally has the go-ahead to try AI, and honestly we don't know where to begin. What does Anthropic's own legal team suggest?**

Mark Pike, Associate General Counsel at Anthropic, advises lawyers to start with pain points rather than technology. His wording, from a December 2025 Anthropic article: "Don't start with 'what can AI do?' Start with 'what do we wish we didn't have to do?'" The questions to ask are what the busiest work is, what is draining the team's energy and what feels repetitive. Anthropic's lawyers followed this order themselves, whiteboarding their pain points in a conference room before turning some of them into Claude workflows.